Adding a tool to a Claude Managed Agents session partway through, without losing the tools it already has, takes three steps: fetch the session with GET, edit the array, then POST it back. The steps are needed because the array sent replaces the old one entirely. Just two agent fields can be changed mid-session, `tools` and `mcp_servers`, through the beta object `BetaManagedAgentsSessionAgentUpdate`.

```
GET  /v1/sessions/{session_id}    read the current array
POST /v1/sessions/{session_id}    send the modified array
```